**On call, and our Inference hooks endpoint is logging a run of 413s on uploads. How urgent is it?**

It needs prompt attention. When your AI security server rejects a file frame (the request for an upload under file checks, in beta), Anthropic counts a webhook failure, not a deny. HTTP `413` is a failure like any other.

There are two consequences. If failure handling is set to **Allow the request**, each of those files proceeds uninspected. Outside shadow mode, the failures also count toward the circuit breaker, and a trip stops prompt checks too.

Either accept bodies up to 64 MiB or have an Owner lower **Largest file size (MB)**. To block a file, respond with HTTP 200 and `{"action": "deny"}`. Inference hooks are Claude Enterprise only.